**Eval sets derived from preserved-thinking captures**

An eval set built from preserved-thinking captures inherits the rule that governs the captures: it is never committed to version control. Captures are unredacted Claude API request bodies, recorded to locate the history edits that invalidate `thinking` blocks on models such as Claude Mythos 5.1. A related rule covers execution. The two diagnostic scripts, `drop_block_probe.py` (which replays captures against the first-party API) and `prefix_diff.py` (which compares consecutive requests), are run only on a machine that is permitted to hold that end-user data.